**Keeping a cached prefix intact: prompt caching on Claude Opus 4.8**

Prompt caching on the Claude API reuses the opening part of a prompt, called the prefix, when a later request starts the same way. A reuse is a cache hit. A miss happens when the prefix has diverged from the earlier request. Releases in May 2026 touched three parts of this: which prompts are long enough to cache, how to change instructions, and how to find the cause of a miss.

*Length.* A prompt must reach a minimum size before it can be cached. Claude Opus 4.8 arrived on May 28, 2026 with that minimum at 1,024 tokens, below the threshold for Claude Opus 4.7.

*Changing instructions.* The same release launched mid-conversation system messages. On Claude Opus 4.8, a developer could add an entry with `role: "system"` to the `messages` array after a user turn. A long-running session could then take new instructions and keep its cache hits. Placement rules limited where such an entry could go, and no beta header was required. The order of roles might look like this, with message text left out:

```json
"messages": [
  {"role": "user"},
  {"role": "system"}
]
```

*Finding the cause of a miss.* Cache diagnostics came out in beta on May 13, 2026. A Messages request had to carry two things: the `cache-diagnosis-2026-04-07` beta header and a `diagnostics.previous_message_id` value. The API then reported a `cache_miss_reason`, which explained the point where the prefix departed from the previous turn.

The header rule is the detail most easily mixed up: the diagnostic feature needed one, and mid-conversation system messages did not.